**Q: Do I need an Anthropic Admin API key to look up rate limits if my team is on Claude Models on Google Cloud (Anthropic managed)?**

No. On Claude Models on Google Cloud (Anthropic managed), you call the Rate Limits API with that platform's own credentials in place of an Admin API key. The address changes too: send requests to the platform's base URL instead of `https://api.anthropic.com`.

Mind the scope of this support. What you can call on that platform are the endpoints that read limits, such as the listing of your organization's rate limits. The Rate Limits API also has operations that set and clear a workspace's limits, and the support stated for Google Cloud (Anthropic managed) covers reading, so plan your tooling there around lookups.